**`allowed_hosts` and the web tools**

`allowed_hosts` lists the hosts open to sandbox code in a Claude Managed Agents (beta) environment with `limited` networking, and it also limits `web_search` and `web_fetch`. A web tool with no domain list of its own returns pages and results only from hosts in `allowed_hosts`, though you should still set `allowed_domains` on it. With no entries, neither tool returns a page or a search result. A host added for a web tool is also open to code in the sandbox. An `unrestricted` environment or a self-hosted sandbox does not limit the web tools.